Requests to the Claude API can carry inlined reference documents, tool schemas and media larger than the task needs, and all of it bills as input. To judge whether cleaning this up is worthwhile, work out what fraction of input spend those three categories consume, counting the parts that could be dropped or deferred. That fraction is the input-hygiene ceiling, the planning figure that places input-token hygiene on a ranked list beside caching, batching, and effort or model changes.